**Claude reads the files in my Agent Skill anyway, so surely `reference\guide.md` and `doc2.md` are fine as they are?**

Both should change. Claude navigates a Skill's directory like a filesystem, so paths and names matter, and files are read on demand rather than all at once.

For paths, always use forward slashes, even on Windows: write `reference/guide.md`. Unix-style paths work across all platforms, while Windows-style backslash paths cause errors on Unix systems.

For names, pick one that indicates what the file contains. `doc2.md` says nothing about its content. If the file holds the rules for validating forms, call it `form_validation_rules.md`.